`WORK_DIR` sets where bash commands run in Anthropic's Python orchestration mode example for the Claude API, a multiagent loop on `claude-opus-5-6`. Normally it is the directory the example was launched from, so pointing the example at a project means starting it there. When the `DOC_TEST_MODE` environment variable is set for Anthropic's automated docs harness, it becomes a throwaway fixture directory that is removed on exit. The two branches assign it as follows:

```python
# DOC_TEST_MODE set
WORK_DIR = tempfile.mkdtemp(prefix="orchestration-")
atexit.register(shutil.rmtree, WORK_DIR, ignore_errors=True)

# DOC_TEST_MODE unset
WORK_DIR = os.getcwd()
```